`create` and `rename` follow different rules in the Claude API memory tool when their target is occupied. For `create`, which writes a file, the reference behavior is to return `"Error: File {path} already exists"`, though replacing the file is also a valid design. Expect such calls, since Claude's tool description says the command "creates or overwrites" a file. For `rename`, which renames or moves a file or directory, there is no such choice: leave the destination intact and return `"Error: The destination {new_path} already exists"`. Your application runs both commands, so its handler code applies these rules.